Hoping to rebuild a deleted allow-list for Claude's outbound calls from Slack, an operations engineer at a ticketing platform searches the change history for the exact URL paths and the token that were in use. Neither turns up.

That is expected. Among Claude Tag Activity Feed events (the Claude Tag API is beta, for Claude Enterprise organizations only), no credential event and no rule event contains a secret or the text of a path prefix or path pattern. A rule covers a domain entry or the hosts and paths that get a Bundle credential.

Organizations that use a customer-managed encryption key, or couldn't be checked for one, see even less. Their events still carry IDs, but fields such as `updated_fields`, `hosts` and `methods` come back empty regardless of the change, so an empty field there doesn't mean nothing was edited.